A reliability engineer for a video streaming service knows that an admin gave Claude access to a monitoring connector in incident channels by matching channel names, instead of picking each channel by hand. His inventory script shows no sign of that arrangement.

The script reads targets from the Claude Tag API, which is in beta and limited to Claude Enterprise organizations. Targets are the attachments of a Claude Tag Bundle, a named set of access such as connectors and repositories, to Slack channels and workspaces. A rule that covers many channels, meaning a Bundle attached to channels by name, is a different kind of attachment, and the targets list doesn't show it. To complete the inventory, he keeps the API results for channel and workspace attachments and opens claude.ai to find the rule-based ones.